Once a conversation has at least one response, each new Claude API request that uses cache diagnostics passes along the ID of the response just before it. A Go program therefore keeps the latest response, `previous` in the code below, wraps its ID with `anthropic.String`, and assigns the result to `PreviousMessageID` inside `Diagnostics`. In the Claude Go SDK the first turn differs: it sends an explicit null from the `v2/packages/param` package.

```go
// later turns
Diagnostics: anthropic.DiagnosticsParam{PreviousMessageID: anthropic.String(previous.ID)},
// first turn
Diagnostics: anthropic.DiagnosticsParam{PreviousMessageID: param.Null[string]()},
```